**The `ANTHROPIC_*` federation variables on EKS**

Five `ANTHROPIC_*` environment variables let an Anthropic SDK client in an EKS pod use Workload Identity Federation without constructor arguments. They are `ANTHROPIC_IDENTITY_TOKEN_FILE` for the projected token's path, plus `ANTHROPIC_FEDERATION_RULE_ID`, `ANTHROPIC_ORGANIZATION_ID`, `ANTHROPIC_SERVICE_ACCOUNT_ID` and `ANTHROPIC_WORKSPACE_ID`. When the Pod spec sets them, the SDK picks them up automatically. In Python that reduces setup to:

```python
import anthropic

client = anthropic.Anthropic()
```